# Keeping saved plugin approvals out of unattended runs

By default, when a Claude Desktop on 3P user clicks **Allow for all tasks** for a plugin MCP server's tool, the approval also reaches scheduled runs that happen with no one at the computer, and the prompt states this. An administrator can cut scheduled runs off from these approvals by giving `mcpScheduledTaskApprovalLifetimeDays` a value. Any value has this effect; only an unset key leaves the default in place.